A grocery co-op's infrastructure team rotates its storage buckets on a schedule, and the automation is about to reach the Google Cloud Storage bucket that receives Claude's safety data for a shelf-labeling assistant. That bucket should be pulled out of the automatic rotation. It is customer-owned storage for Enterprise Frontier Safeguards (EFS), a beta feature of Claude Platform, and Anthropic limits the number of buckets. Because of that limit, a move to a new Google Cloud Storage bucket begins with a conversation with the organization's Anthropic account team, before any move is made.

The same first step applies to an organization that keeps this data in Amazon S3 today and wants to move to a Google Cloud Storage bucket: talk to the account team, for the same reason. The co-op's team can replace the scheduled job with a task to contact Anthropic.